**I'm trying to get the typography right on the number tiles. What sizes and weights does the build-dashboard skill give the label, the big number and the change line?**

In the `/build-dashboard` skill of Anthropic's Data Analyst plugin, those tiles are KPI cards, and each has three text classes. `.kpi-label` is 13px uppercase text in the secondary color with 0.5px letter spacing. `.kpi-value`, the big number, is 28px at font-weight 700. `.kpi-change` is 13px at font-weight 500.

```css
.kpi-label {
    font-size: 13px;
    color: var(--text-secondary);
    text-transform: uppercase;
    letter-spacing: 0.5px;
}

.kpi-value {
    font-size: 28px;
    font-weight: 700;
}

.kpi-change {
    font-size: 13px;
    font-weight: 500;
}
```

The label's `--text-secondary` variable is `#6c757d`.